**Does the Speko plugin have anything for evaluating voice agents, or is it only for building them?**

It has a full group of evaluation tools, all under the `agents.evals` prefix. Speko's Claude marketplace listing shows these:

```
agents.evals.create
agents.evals.update
agents.evals.delete
agents.evals.list
agents.evals.generate
agents.evals.run
agents.evals.runs.list
agents.evals.runs.suggest_fix
agents.evals.suggest_prompt_fix
agents.evals.trends.get
agents.evals.character.set
```

As the names indicate, the set covers managing evals (create, update, delete, list), generating and running them, listing runs, suggesting fixes, getting trends and setting a character.